**Q: I'm new to scenario modeling. When Claude builds a DCF with the dcf-model skill, how does the spreadsheet flip between bear, base and bull cases?**

One cell controls the switch. The dcf-model skill, part of the model-builder plugin in Anthropic's anthropics/financial-services GitHub repository, tells Claude to use a case selector cell such as `$B$6`, where 1 means Bear, 2 means Base and 3 means Bull. A consolidation column holds INDEX formulas that read the selector and pull values from the chosen scenario block:

```
=INDEX([Bear FY1 growth]:[Bull FY1 growth], 1, $B$6)
```

That consolidation column typically sits in the next column to the right of the scenario blocks, and the projection formulas of the discounted cash flow model reference it.